`client.beta().agents()` and `client.beta().environments()` are two of the resource accessors for Claude Managed Agents (beta) in the `anthropic` crate, Anthropic's Rust SDK. The first handles agents and the second handles environments. Both hang off `client.beta()`, where the SDK keeps its Managed Agents methods, and each method attaches the beta header on its own. Here `client` is an SDK client that was constructed earlier, and the two params values were built beforehand:

```rust
let environment_id = client.beta().environments().create(environment_params).await?.id;
let agent_id = client.beta().agents().create(agent_params).await?.id;
```